Add Federation Rule Workspace, the Claude API beta endpoint that enables a workload identity federation rule for a workspace, does not check whether the rule's target service account is a member of that workspace when the rule is enabled. Membership matters later: token exchange into the workspace is rejected unless the target service account is a member. The default workspace is a special case, because the target service account is implicitly a member of it.